Rafael administers Claude Enterprise for a chain of hotels. He defined a narrow set of permissions for the front-desk group, with Claude Code off and fewer models. The next morning a receptionist still sees Claude Code and every model.

The likely cause is that the receptionist is still on a built-in role such as User. In Claude Enterprise, a custom role's settings for capabilities, model access, connector permissions and admin permissions take effect only for members on a custom role. Members on a built-in role keep every surface, model and connector that is enabled organization-wide. The fix is to set the front-desk members' role to Custom, either by hand or through the role mapping from the identity provider (IdP). If another team runs provisioning, Rafael tells them which IdP group maps to the Custom role.